`aws-external-anthropic:*File` selects seven IAM actions from the file and user profile groups on Claude Platform on AWS, and only three of them belong to the Files API: `CreateFile`, `GetFile`, and `DeleteFile`. The remaining four are `CreateUserProfile`, `GetUserProfile`, `UpdateUserProfile`, and `DeleteUserProfile`. They are caught because IAM ignores case when it matches action names and "Profile" ends in "file". `ListFiles` is left out, since its name ends in "files". A statement meant to allow or deny only Files API actions should name `CreateFile`, `GetFile`, `ListFiles`, and `DeleteFile` individually.